`b.type == "text"` is the check that picks the written answer out of a Claude Messages API response in the Anthropic Python SDK. The response's `content` is a list of typed blocks rather than one string, so code tests each block's `type` before reading its `text`.

```python
text = next((b.text for b in response.content if b.type == "text"), "")
```

Here `response` is the result of `client.messages.create(...)`. The expression yields the text of the first text block, and the `""` passed as the second argument to `next` is returned when no such block exists.